**We define zero custom tools, only web search. Surely we can skip all the stop-reason loop stuff?**

You still need it for `pause_turn`. Web search is a server tool, and the Claude Messages API returns `pause_turn` when its server-side sampling loop reaches the iteration limit, 10 per request by default. Any agent loop that uses server tools should handle that value, whether or not you run tools of your own.

Write it as a real loop, because a continuation can pause again. After each response, check `stop_reason`, send the content back when it says `pause_turn`, and include the container ID whenever the response has a `container`, so that the turn keeps its files. Under Resumable Messages (beta), continue with the resumption token instead.